Devon manages a small plumbing company and has almost nothing written down about how it works. All he has is the transcript of one call with his dispatcher, and he wonders whether that is enough to begin getting advice on his operations.

The "start" component of FDE App, a plugin in the Claude marketplace described as a Forward Deployed Engineer for a company, is meant for this first step. According to the plugin's listing, start sets up the company, takes the first evidence and shows a first useful result. The listing names four forms that the evidence can take: a few sentences, a call transcript, SOPs (standard operating procedures) or an export. Devon's transcript is one of the four, so he can use start, set up his company and hand over the transcript. A few sentences about the business would also qualify.